**Tracing where data lands under Enterprise Frontier Safeguards**

Connecting your own bucket to an Enterprise Frontier Safeguards (EFS) workspace on Claude Platform doesn't mean that everything is stored in it. For a company offering EFS to customers, the destination depends on the kind of data, the timing and the workspace.

| Data | Condition | Outcome |
| --- | --- | --- |
| Batch prompts and responses | EFS workspace, organization without Legacy Zero Data Retention (ZDR) | Anthropic stores them outside your bucket. |
| New batches | EFS workspace, organization with Legacy ZDR | The workspace refuses them. |
| Sealed Safety Data | EFS workspace, before the bucket change takes effect | It might go to Anthropic-managed storage. |
| Traffic to models that require 30-day data retention | Workspace with EFS off, for customers who aren't eligible for EFS | The **Anthropic managed** card is needed. |

The third row is temporary, and you avoid it by waiting. Confirm that the bucket change took effect, and only then send real traffic. Test requests have a gate of their own: hold them until Anthropic has approved your first user profile. Onboarding your first customer leads to that approval, and so does using one user profile for your whole application.

The fourth row describes a setting you choose. **Anthropic managed** is the Claude Console's option for storage that Anthropic runs.

Attaching storage also changes what the bucket and key can do afterward. Once your bucket is attached, no other Anthropic organization can use it for customer-owned storage, so pick a bucket that a second organization won't need for that purpose. If you attach a customer-managed key, that attachment is permanent.